Both routes for shielding a project from zero data retention (ZDR) involve waiting for your Anthropic account team's confirmation. With a new project, which must satisfy the 30-day retention requirement of its models, the step you delay is linking it in the Verification Portal. With a project that's already linked, the step you delay is accepting the Platform Zero Data Retention terms, so this route exists only before acceptance, and the entire project has to satisfy that retention requirement. These options serve requests that shouldn't get ZDR on Claude Models on Google Cloud (Google managed).